**Does the listing tier matter for Continue with Claude, or is any directory listing fine as long as people can find the connector?**

The tier matters. A connector with a Community listing can't offer sign-up with Claude; the connector needs a Verified listing. Being Verified isn't sufficient alone, either. The listing also has to be published, and it must have one server address, so an unpublished Verified listing or one with several addresses doesn't qualify. If your connector is on a Community listing today, it needs a Verified one before new users can sign up while adding it. Signing in with Claude is a Beta Service, so its behavior can change.